**Rules for the advisor tool's `max_tokens` value**

The advisor tool's `max_tokens` (beta, type `advisor_20260301`, Claude Messages API) follows three rules. It cannot be lower than 1024. It cannot exceed the advisor model's own output cap, and a value that does returns a 400 error. It is applied to each advisor call independently, so calls in one request never draw from a common pool.

```python
tools = [
    {
        "type": "advisor_20260301",
        "name": "advisor",
        "model": "claude-opus-5-6",
        "max_tokens": 1024,
    }
]
```

This Python definition uses the smallest permitted cap.